**Q: For a dashboard, I only need to know which agent and which agent version each session came from. I think the Bedrock session list gives exactly that. True?**

True. In the list of Claude Managed Agents sessions on Amazon Bedrock (beta), a session's agent is a `BetaManagedAgentsBedrockSessionListItemAgent` object with just two fields:

- `id` is a string, the unique identifier of the agent.
- `version` is a number in int32 format, the version of the agent the session was created from.

Nothing else about the agent appears in a list entry. If the dashboard later needs the full `agent` definition, fetch the individual session with GET `/anthropic/v1/sessions/{session_id}`.